A fixed number in a request's `thinking` parameter, such as the 10000 below, is the mark of the older way to control how deeply Claude thinks. That number is `budget_tokens`, and the Claude API setting it belongs to is extended thinking, which is deprecated and intended for earlier models. The Python SDK example uses Claude Sonnet 4.6, where the request works despite the deprecation. Claude 4.7 and later models reject the `"enabled"` type.

```python
client = anthropic.Anthropic()

response = client.messages.create(
    model="claude-sonnet-4-6",
    max_tokens=16000,
    thinking={"type": "enabled", "budget_tokens": 10000},
    messages=[{"role": "user", "content": "How many days are in 17 weeks?"}],
)
```